**The only reason `config.py` imports `httpx` is one `httpx.Timeout`. For anthropic 1.x, is swapping in `httpx2` the cleanest fix?**

A cleaner one is to delete the import. The `anthropic` Python SDK re-exports several HTTP types, that is, it offers them under its own package name, and these are preferred over importing `httpx2` whenever they let you drop the import entirely:

```python
from anthropic import Anthropic, Timeout

client = Anthropic(timeout=Timeout(60.0, connect=5.0))
```

Four are available: `anthropic.Timeout`, `anthropic.DefaultHttpxClient`, `anthropic.DefaultAsyncHttpxClient` and `anthropic.DefaultAioHttpClient`. All four are unchanged in 1.x and already built on `httpx2`, the maintained `httpx` fork that serves as the SDK's HTTP layer. A direct `httpx2` import is still the route for other objects you pass in, such as `HTTPTransport(...)`.